**Q: Which Claude for Manufacturing skills lose something without a live maintenance system connection?**

Six skills read the maintenance system (CMMS) through a live custom connector, with Limble as the plugin's worked example. Two lose specific content without it. `breakdown-diagnosis` loses live asset records, open tickets and the current PM plan, and reads history from the export. `daily-production-report` loses its "maintenance work orders in progress" line, which is filled from the maintenance export where one exists and is otherwise omitted, with the report saying so.

The other four are `breakdown-to-next-report`, `morning-plant-pulse`, `data-consolidate` and `root-cause-capa`. They read maintenance data from the export and name it export-sourced in the freshness banner.